After skimming forty test messages for a Claude-powered hotel concierge, the front-desk manager writes back: "Mostly, but nobody here asks about late checkout, and we get that daily." The developer is tempted to add a few such messages and carry on.

In the `/claude-api build-eval` workflow, which builds an eval (example inputs, a runner and a grader) for a Claude app, that reply does not count as approval of the input set. Work waits until the owner has looked at the cases and said yes. A "mostly, but..." answer calls for two actions: fix the "but", then show the revised set to the owner again.

Adding the late-checkout messages is therefore half the job. The developer also sends the updated list back to the manager, and proceeds only when she has seen it and agreed.